**Why a Claude Code session can quit at launch with no usable model**

A Claude Code session that stops at launch and says it can't start because of the default model has run out of permitted models. The organization's managed settings (policy deployed by administrators) rule out the first-choice model, and they rule out each fallback too. Rather than run a model the organization has blocked, Claude Code exits. This behavior applies to sessions that would begin on the Default option, the model choice that resolves to one model and steps down to others.